Milliseconds were the habit in this codebase, so a developer at a construction-equipment dealer wrote `600000` for a ten-minute lifetime when adding an `oauth2_jwt_bearer` credential to a Claude Tag Bundle. With this type, Claude Tag signs a JSON Web Token (JWT) and exchanges it for an access token. The request returned `400` with no error code.

In the Claude Tag API (beta, Claude Enterprise organizations only), `jwt_lifetime_seconds` is an integer in seconds that must be 1–3,600, and it defaults to 300. Ten minutes is `600`:

```json
{
  "type": "oauth2_jwt_bearer",
  "private_key": "<unencrypted RSA key in PEM format>",
  "token_endpoint": "https://login.example.com/oauth2/token",
  "issuer": "crm-client",
  "audience": "https://login.example.com",
  "jwt_lifetime_seconds": 600
}
```

That object is the request's `auth`. Its text settings have a ceiling as well: `token_endpoint`, `issuer`, `audience`, `subject` and `scope` are limited to 4,096 bytes each, and exceeding that also returns `400` with no error code.